**I've skimmed Anthropic's plugin-dev toolkit, and my impression is that the plugin-settings skill is the one for writing slash commands with arguments. Have I got that right?**

No, slash commands belong to a different skill. In plugin-dev, the Plugin Development Toolkit for Claude Code plugins, command-development covers creating slash commands with frontmatter and arguments. The plugin-settings skill covers configuration patterns that use `.claude/plugin-name.local.md` files. Two other skills round out the authoring side: agent-development covers creating autonomous agents with AI-assisted generation, and skill-development covers creating skills with progressive disclosure and strong triggers.